Better patent research workflows are the benefit promised in the marketplace listing for one Claude plugin, which says the improvement will be dramatic. The mechanism it names is access: once connected, a user's large language models can reach a proprietary semantic patent search engine and retrieval capabilities belonging to Clerq. The plugin that provides this connection is the Clerq MCP, and the promise of improvement is its listing's own claim.